**Q: Where does `VertexBackend.fromEnv()` get its region and project, and how does it authenticate?**

It reads two environment variables, `CLOUD_ML_REGION` and `ANTHROPIC_VERTEX_PROJECT_ID`, and it uses Application Default Credentials.

`VertexBackend` is the Anthropic Java SDK's backend for Claude Models on Google Cloud (Google managed). Add `com.anthropic:anthropic-java-vertex` alongside the base `anthropic-java` dependency, set the two variables, and pass the backend to the client builder:

```java
AnthropicClient client = AnthropicOkHttpClient.builder()
    .backend(VertexBackend.fromEnv())
    .build();
```

You can also create it with `VertexBackend.builder()`. Check which offering you are on first: the Anthropic managed version of Claude Models on Google Cloud uses a different class, the beta `GoogleCloudBackend`, with different variables.